The alts-brief skill in Anthropic's Claude for Financial Advisors plugin tells Claude not to guess a connector's tool-name prefix, and gives `mcp__icapital__*` as the kind of guess to avoid. According to the skill, real connector tool names use opaque, unpredictable prefixes. Claude is instead to take the names from its own tool list or, when a platform's tools are not there, from a `ToolSearch` by the platform's name. The names it finds are handed to the read, the dispatched request that pulls the client's data from that platform.